A fallback request is the re-run that happens when automatic model switching moves a Claude Opus 5.6, Opus 5.5, or Opus 5 conversation to another model after a block. For users opted into automatic switching, the fallback response is charged separately, at the rates of the model that responds. Anthropic provides a credit to compensate for the cache miss of the fallback request.